When a member launches a Claude Managed Agents (beta) session from the Claude Console, or with a personal key scoped to one workspace, the resulting usage is reported under that member. You can see this in the legacy Usage and Cost API, since its usage report contains session usage too. Group the report by `account_id` to get the ID of the member who began the session.